`inferenceGatewayAuthScheme` (Gateway auth scheme, since version 1.3036.0) controls how Claude Desktop on 3P sends the gateway credential on the wire. It is an enum with two values: `bearer`, the default, uses an `Authorization: Bearer` header, and `x-api-key` uses an x-api-key header. The older setting `inferenceGatewayAuthScheme: "sso"` is deprecated, and `inferenceCredentialKind: "interactive"` replaces it. The deprecated value keeps working, and no end date has been set.